# Design Note: How Much to Rely on an MCP Extension at Each Stage

Before a client or server depends on a Model Context Protocol (MCP) extension, an optional addition to the core specification, its lifecycle stage should be checked. There are three stages, and promotion into the core specification may follow. The stage determines the permitted changes, their approver and the expectations an implementer can hold. The Extension Maintainer approves changes throughout. A SEP is a proposal in the MCP project, and SEP-3392: Extension Lifecycle holds the full rules.

| Stage | How an extension enters | When its protocol may change |
| - | - | - |
| Experimental | An Extension Maintainer adds it, or any Maintainer creates an `experimental-ext-` repository | Any change, at any time, without notice |
| Beta | An Extensions Track SEP | Any change, with breaking changes expected to be rare |
| Stable | A second Extensions Track SEP | Only with a new core protocol revision |

**Experimental.** Implementers are promised nothing. The design may be reworked or may disappear, so code built on it may have to be rewritten or removed.

**Beta.** Real usage is welcome. Breaking changes can still happen, but they are documented, so a team that adopts a Beta extension should plan to follow that documentation.

**Stable.** Behavior is fixed within a protocol revision. A team needs to revisit its implementation when the core protocol gets a new revision, since that is the only time the extension's protocol can change.

MCP Apps illustrates the last case. This extension, kept in `modelcontextprotocol/ext-apps`, lets MCP servers show interactive charts, forms and video players inline in the conversations of conversational MCP clients. Because it is Stable, its behavior holds steady for as long as a given protocol revision is in use.